**Q: A reviewer flagged my root for our Claude Enterprise MCP tunnel with the note "BasicConstraints not critical." The value looks right to me. Are they being picky?**

The reviewer is correct. For your own certificate authority (CA) certificate, the `BasicConstraints` requirement has two parts, and both must hold: the extension says `CA:TRUE`, and the extension is marked critical. A root with the right value but without the critical marking satisfies only half of the rule, so it needs to be issued with both.

The rule is not tied to one certificate option. It holds for "Your own CA" and for "Your own server certificate". Don't use the upload to settle the question, since a successful upload doesn't prove that a CA meets every requirement.